`GET /v1/organizations/plugins/{plugin_id}` looks up one plugin, and like the other Plugins API reads and lists it normally succeeds while a Claude Enterprise organization's customer-managed encryption key is unavailable (a `503` remains possible). What changes is the content: `display_name`, `description`, `manifest_version`, `release_notes`, and `components` are returned as `null`. In a list response, these `null` values can appear on every plugin and version, so they do not establish that a plugin declared nothing for those fields.